Believing that a proxy host, TLS keys or a tunnel token has been compromised means halting the tunnel stack before anything else. The upstream MCP servers are detached next, the tunnel is archived, and Anthropic support is told. After that come a freshly provisioned tunnel and rotation of OAuth tokens issued by the affected servers, with a log review ahead of restoring service. This sequence is the breach response for MCP tunnels on Claude Platform, in research preview; Claude Enterprise follows a separate procedure.